**Keeping Python variables across Messages API requests**

Suppose code run by Claude's code execution tool binds a Python variable in one beta Claude Messages API request, and a later request needs that binding. The interpreter state carries over when programmatic tool calling is in use and the later request reuses the same container. This behavior is called REPL state persistence. Version `code_execution_20260120` of the tool introduced it on top of `code_execution_20250825`, so the tool entry for this case can look like the following.

```json
{"type": "code_execution_20260120", "name": "code_execution"}
```